If one reporting script has to serve both a Claude Console organization and a Claude Enterprise organization, it needs a separate credential for each. Both can query the beta Usage and Cost Analytics API on Claude Platform for tokens, requests and spend. The Enterprise side requires a `read:analytics` key. On the Console side you have a choice between an Admin API key and an `org:admin` OAuth token.